**Custom blocked prompt message** is an Inference hooks setting for Claude Enterprise organizations. It holds up to 500 characters that are appended to the error an end user sees after your AI security server denies a request or a file, usually a contact or a place to ask for an exception. The user reads the server's per-request `deny_reason` if there is one, then a blank line, then your text. Without custom text, a built-in default points the user to their administrators. You can also turn the appended message off, which leaves only the `deny_reason`.